**Q: What's in the context window when an always-on agent wakes up?**

Before doing any work, the agent loads the system prompt, tool definitions, and memory files. Anthropic's "Building always-on agents" guide calls this initial context "overhead." It is included in every run, so Anthropic recommends keeping it lean and using prompt caching to lower costs.

What comes on top depends on the session, which is the transcript of messages and tool calls that a run works inside. A new session starts with only the overhead and the events that triggered the run. An existing session also brings back the messages and tool calls from its earlier runs.